In April, a freelance translator sent the government a first tax payment for the year. She now worries that a fresh estimate for the next quarter will ignore it and overstate what she owes.

The quarterly estimate example in tax-season-organizer, a skill in Anthropic's Small Business plugin, deals with this before any arithmetic. Its second step puts one question to the user: "Have you made any estimated tax payments so far this year?" The answer matters because payments already made are subtracted from the estimated annual liability.

Sarah, the made-up sole proprietor in the example, replies: "I paid USD 2,000 in April for Q1." The calculation then takes her estimated annual liability of USD 49,097, subtracts USD 2,000 and leaves USD 47,097 to spread over the remaining quarters.